A finance controller has a spreadsheet of hours saved and must decide whether the trial is ready to go company-wide. According to Anthropic's guide "Deploying Claude across your organization," hours saved are not the only signal that a Claude Cowork pilot is working. The other is champions, the early adopters running the pilot, starting to write their own skills, meaning workflows they used to run by hand turned into something reusable. Each such skill becomes an asset that the rest of the organization can inherit. The guide recommends tracking how many champion-authored skills exist at the end of the pilot in Months 2-3, and it calls that count the leading indicator for the Scale phase in Months 4-6.